**Product descriptions landed on the wrong products after a batch run**

*I generated catalog copy with Claude's Message Batches API and saved result 1 to product 1, result 2 to product 2, and so on. Now a lamp has a sofa's description. What went wrong?*

Position is the culprit. The Message Batches API makes no promise about result order, so the output for your second request can show up ahead of the first. Each request you submitted carries a unique `custom_id`, and each result repeats it, so always use that value as the join key. In the Python SDK:

```python
import anthropic

client = anthropic.Anthropic()

products = {"sku-1001": "lamp", "sku-1002": "sofa"}  # keyed by custom_id

for result in client.messages.batches.results("msgbatch_01HkcTjaV5uDC8jWR4ZsDV8d"):
    print(products[result.custom_id], result.result.type)
```